REVIEW.md in the anthropics/anthropic-sdk-typescript GitHub repository is a set of code review instructions for the Anthropic SDK for TypeScript. It sorts findings into two groups: those a reviewer should report as Important, alongside functional bugs, and those a reviewer should not report. Most of the file is generated. The exception is the part headed "This repository's own rules", which holds the rules for reviewing the repository's hand-written code. Any change elsewhere in the file belongs in the generator.